Code written in Java, PHP, Go or C# reads the number of prompt-cache tokens served on a Claude API request through camel-case or Pascal-case names, not the snake_case form used in Python, TypeScript, Ruby and Rust. With the Java SDK the value comes from two chained method calls, `.usage().cacheReadInputTokens()`. The PHP SDK uses `$message->usage->cacheReadInputTokens`. The Go and C# SDKs share one form, `resp.Usage.CacheReadInputTokens`.

```php
echo $message->usage->cacheReadInputTokens;
```